**Q: How do I read back what was said in an old session? TypeScript Agent SDK.**

Call `getSessionMessages()`. The Claude Agent SDK for TypeScript added it in version 0.2.59, and it reads a session's conversation history from that session's transcript file. It supports pagination through the `limit` and `offset` options, so you can fetch part of a long conversation instead of all of it.

Version matters for big sessions. Release 0.2.69 improved the memory usage of `getSessionMessages()` for large sessions with compacted history, so a project on a version between 0.2.59 and 0.2.69 lacks that improvement until it upgrades.